Before reviewing a batch of machine-written chip support circuits, a senior engineer named Kwame wants a list of the mistakes known to recur in this kind of work. Anthropic's December 12, 2025 article on Diode Computers named three common failure modes in auto-generating circuit board reference designs, the schematics that show what components a chip needs to operate. The first is missing nuances from the datasheet about how circuits should be configured. The second is misinterpreting reference schematic images. The third is misunderstanding or misusing Zener, the language Diode develops for describing printed circuit board schematics. Kwame can organize his review around those three: compare the configuration with the datasheet's details, compare the wiring with the schematic images, and check that the Zener is used correctly.